**`retry_status` on `s3_mount_error`**

For `s3_mount_error`, the general mount failure in beta Managed Agents sessions on Amazon Bedrock, `retry_status` is always `exhausted`. The client fixes the cause, if there is one, and sends a new message, which tries the mounts and copies again. Messages the session has already accepted are kept, so they should not be sent again. One case needs more: if the sandbox stopped while a tool call was running and the retry also fails, create a new session.